**Browser sign-in when an agent runs `mcpdo connect`**

An agent with no TTY on stdin or stderr may connect to an MCP server that needs a browser sign-in. Unless `MCP_AUTO_OPEN_ENABLED` is forced on, the MCP Inspector's experimental `mcpdo` client exits `0` right away and hands back an `authUrl` for the agent to pass to the person signing in. Reconnecting is the wrong response. Once the person has signed in, the first real command completes the connection, and until then `mcpdo connections/list` shows `pendingAuthSignedIn`. The initial state is flagged in the `connect` output as `pendingAuth: true`.